Two developers ask Gareth, an IT administrator for a company on a Claude Enterprise plan, why the Default row in their model lists shows different names. Gareth has never chosen a company-wide model.

Claude Code v2.1.280 or later records a default saved with `/model` on the user's claude.ai account when that user is on an Enterprise plan and logged in with that account. When the admin hasn't set an organization default model, the Default option can resolve to the recorded model, and when it does, the picker's Default row shows that model's name. Two people with different recorded choices can therefore see different names.

There is an exception. If model restrictions exclude the recorded model, or it isn't available to the account, and no organization default model is set, Default resolves as if nothing were recorded. Choosing Default itself doesn't change what is recorded.